Tomás started a cloud session of Claude Code from his laptop and is partway through a long refactor. He decides he would like Claude's replies presented in a different style, but he is not at a local terminal, and he does not remember which styles exist.

Version 2.1.269 of Claude Code added the `/output-style [name]` command, which both lists output styles and switches between them. The square brackets mark the name as optional. The command works over Remote Control and in cloud and other headless sessions, so Tomás can use it from where he is. He lists the styles first, then passes the name of the one he wants:

```
/output-style
/output-style [name]
```